**A fleet manager tired of spreadsheets**

Dana manages a regional delivery fleet. Each morning she downloads exports, pastes them into spreadsheets, and finds the numbers already out of date by lunch. She wants to ask questions about her trucks and get answers from current data.

Samsara MCP, a plugin listed in the Claude marketplace, is aimed at this problem. It connects Claude to a user's Samsara account. According to its listing, users can "run day-to-day fleet operations from one place, using live data instead of exports and spreadsheets." The listing summarizes the idea as "Ask Claude about your fleet and get answers from live Samsara data."

Dana would open the Samsara plugin page and choose Add to Claude. She signs in with her Samsara account using OAuth, and an administrator in her organization must enable MCP access.